A solo developer, Farah, runs a small ticketing app and spends her evenings chasing bugs one at a time. She has used Claude on Amazon Bedrock for single questions and answers, and now she wants to see how Claude can take on longer coding and on-screen work.

The Agents module of the Claude Academy course "Claude with Amazon Bedrock" is the part to open. Its lessons are "Claude Code in action", "Enhancements with MCP servers" (MCP stands for Model Context Protocol), "Parallelizing Claude Code", "Automated debugging", "Computer Use", "How Computer Use works" and "Qualities of agents". Farah's bug backlog points her to "Automated debugging" and "Parallelizing Claude Code", while the two Computer Use lessons address her interest in on-screen work. Agents is the last topic module before the course's final assessment quiz at academy.claude.com.